**Where the end-to-end capture Stop hook belongs**

The end-to-end capture Stop hook, `e2e-stop-hook-capture.sh`, should be installed only on runners that serve a test Claude Code self-hosted environment (public beta, Team and Enterprise plans). Whenever the directory named by `E2E_REPLY_DIR` exists, the hook writes every session's final reply to disk. On a throwaway CI runner that is harmless. It should not be carried into a production-environment runner image, where the variable might be set by accident.